**A slimmed-down ping for an auction cataloguer**

While auction staff photograph a lot, their description-writing tool sits idle. To keep its context stored, the developer drafted a small ping with a shortened history and a fresh set of headers, hoping to save money.

The Claude API's tool for this is the pre-warming request, sent as a keep-alive for the 5-minute prompt cache, and it must be a faithful copy. Start from the previous request, set `max_tokens` to 0 and remove `stream` if present. Leave every byte of the prefix, the cached opening of the request, untouched. Send the original headers too: without the original `anthropic-beta` header, beta-gated fields in the replayed body are rejected.

The copy refreshes the cache's lifetime, returns no output, and costs little more than the cache read. Requests using `thinking.type: "enabled"`, structured outputs, a forced tool choice or top-level `compaction` cannot be replayed this way.